Two lifetimes appear in the plan for a theater's C# box-office assistant: ten minutes for a seating chart PDF sent to Claude, and six months for the season brochure, with the option of extending either one afterward.

The Claude Files API supports a lifetime through `ExpiresInSeconds` on `FileUploadParams` in the Anthropic C# SDK (12.41.0 or later, no beta header), but neither number fits. The value is a whole number of seconds from 3,600 (1 hour) to 7,776,000 (90 days), counted from the upload. Extension is out too, because the expiry can't be changed later. The developer settles on one hour for the chart:

```csharp
FileMetadata chart = await client.Files.Upload(new FileUploadParams
{
    File = new BinaryContent
    {
        Stream = File.OpenRead("seating.pdf"),
        FileName = "seating.pdf",
        ContentType = new("application/pdf"),
    },
    ExpiresInSeconds = 3600,
});
```

A message that references an expired file fails, and expiry is not a guaranteed-deletion control.